**Third-party services and Claude account deletion**

Third-party services that offer access to Claude, such as Quora's Poe or Slack, are where their users must send account deletion requests. A person who reaches Claude through one of these services needs to ask that service provider to delete the account. Poe and Slack are examples only, and the same rule covers access to Claude through other third-party services.